**Say my design needs message threads but my cloud doesn't offer them for Claude. What are my options?**

You have two: call the first-party Claude API for that feature, or solve the problem with a different approach on your current platform. That holds for any Claude feature missing from Amazon Bedrock, Google Cloud Vertex AI, Microsoft Foundry or Claude Platform on AWS.

Message threads make a good example. They are in beta (`message-threads-2026-08-12`) on the first-party Claude API, Claude Platform on AWS and Microsoft Foundry, and not supported on Bedrock or Vertex AI. Since either option changes your design, confirm each feature's availability on your target platform before writing the code for it.